**Q: After losing the connection I open a new stream and carry on. Is that the whole recovery for a Managed Agents session with async tools?**

It's half. Reopening the stream is right, and you should keep doing it until the turn is over, whether the stream dropped or the server ended it without an error after several quiet minutes. The other half is reading the session's history to find the events you missed while disconnected.

That step matters because, with async tools, Claude Managed Agents keeps a session `running` while other work can continue. A tool call that arrived during the gap might never be followed by an idle event. While catching up, check each call's event ID against your record of started calls so that nothing runs twice.